A utilization reviewer handling a request from a clinic in Texas needs the Medicare policy for that region, along with its wording and codes. Regional policies are Local Coverage Determinations (LCDs), issued by Medicare Administrative Contractors. The CMS Coverage MCP connector has two tools for them, both listed in the Healthcare MCP Tool Reference of Anthropic's Prior Authorization Review Skill in `anthropics/healthcare`.

The first, `cms_search_lcds`, searches LCDs and can be filtered by state or by contractor, so the reviewer can limit the search to Texas. The second, `cms_lcd_details`, retrieves the full LCD: its policy text, HCPC codes, ICD-10 diagnosis codes and related documents. Searching locates the policy, and the details tool supplies the text and codes the reviewer wants to read. Any recommendation the skill drafts still requires review and confirmation by an appropriate professional.